**The secret file for a managed hook on an SSH remote machine**

A secret file holds a token or other secret for a plugin hook that was copied into Claude Code managed settings on a Claude Desktop SSH remote machine. The script reads the secret from this file, which only the people the hook applies to can read. The secret comes out of the scripts and the hook, because other users of the machine can read those. Claude runs as those same people and can read the file, so choose a secret you're willing to give both them and Claude.